**Where's the form to apply for the Verified badge on my connector? I'd also like to apply for a better spot in the Claude directory.**

Neither form exists. In Anthropic's directory of plugins and connectors, there is no separate application for the **Verified** label on a listing, and none for where in the directory a listing is placed. Anthropic decides both. An MCP connector is approved as a Community connector by default, and Anthropic may escalate it to Verified review.

You may be thinking of the **Request verified** option in the developer portal at claude.ai/directory/manage. That option asks for Verified status for your organization, which is separate from the label on a connector listing.